Trust in the operator is the test for whether an MCP server belongs in your self-hosted Claude Managed Agents grant settings. The reason is what happens once an agent's OAuth access token arrives there: the MCP server can act with it, forward it, or return it inside a tool result that then joins the history of the session. This holds for every token that the MCP server gets through workload authorization grants (WAG), which are in beta.